If a Go application calling the Claude API needs the most powerful model, the id to pass in the Anthropic Go SDK is the Fable model `"claude-fable-5-2"`:

```go
Model: "claude-fable-5-2",
```

With no stated preference about the model, the recommended starting point is Claude Opus 5.6, written `"claude-opus-5-6"` in that same `Model` field of `anthropic.MessageNewParams`.